**Q: Claude keeps writing one giant cell for my data job in the code execution tool, as if it had unlimited time. Anything I can change?**

Try the tool version `code_execution_20260521`, which the Claude API supported from June 11, 2026. The code execution tool has a 90-second execution time limit per cell. This version discloses that limit in the tool description, so Claude can see it and budget long-running cells accordingly.

Set the tool's `type` to the new version string; no beta header is required.

```
type: "code_execution_20260521"
```

What the version added was the disclosure. The limit it states is still 90 seconds per cell, so heavy work has to fit within that.